While testing a recipe scaling assistant, a developer asked the Claude API to preserve reasoning for three assistant turns. She expected thinking from three completed replies to survive and found less than that.

The explanation is how the count works in thinking block clearing, the `clear_thinking_20251015` strategy of context editing (beta, header `context-management-2025-06-27`). In `keep`, the `thinking_turns` value N includes the assistant turn in progress. Turns with no thinking blocks use up the count too.

A value of 3 therefore covers the last 3 assistant turns, and the one in progress is among them, which leaves two earlier turns. If one of those two contains no thinking, it still takes a slot. The edit she tested, as written in Python inside `context_management["edits"]`:

```python
{
    "type": "clear_thinking_20251015",
    "keep": {"type": "thinking_turns", "value": 3},
}
```

To cover three earlier turns plus the current one, she sets `value` to 4.